Computer use tool versions `computer_20251124` and `computer_20250124` predate the `computer_toolset_20260801` toolset and are costed with different numbers. Their overhead has two components. Between 466 and 499 tokens are added to the system prompt, and each tool definition takes about 735 input tokens, a figure measured with `computer_20250124`. Neither component applies to a Claude request that declares `computer_toolset_20260801`, which has its own overhead of about 4,500 input tokens with default members.